**From an `estrg_` ID to a list of workspaces**

An on-call engineer holds a bucket ID such as `estrg_01SDCCSbTxrXDpWc1phhtcfK` from a storage failure event, but events from Claude API organization webhooks (beta) don't say which workspaces use a customer-owned storage bucket. The match is made from the workspace side. List the organization's workspaces through the Admin API, adding `include_default=true` and the header `anthropic-beta: efs-2026-10-01`. The affected ones are those where that ID appears in an `external_storage_id` field under `inference_data_privacy`.